**How Upload File treats `filename`**

The `filename` of the `file` form part in a Claude API Upload File request (`POST /v1/files`, beta) is not always stored as sent. The API keeps only its final path component, so `reports/2025/document.pdf` becomes `document.pdf`. When `filename` is absent or empty, the API substitutes the name `unnamed` and appends the extension for the file's stored `mime_type`, provided that extension is known.